**Mid-conversation system messages**

A mid-conversation system message is an entry in the Claude Messages API `messages` array with `"role": "system"`. On supported models, it applies a system instruction partway through a conversation. Place it right after a user turn, and keep it in that position in later requests. It has the same authority as the top-level `system` field. Inserting one doesn't invalidate the prompt cache for the content that precedes it. As a Python dictionary, the entry looks like this:

```python
{"role": "system", "content": "From here on, give direct answers."}
```